**Three kinds of custom category compared: Claude Code Security Reviewer Action**

The Claude Code Security Reviewer Action (`anthropics/claude-code-security-review`) lets a team add its own vulnerability categories to the security audit that Claude runs on code changes. Its documentation suggests three kinds of category to write and gives one example of each. They differ in where the checks come from.

| Kind | What it adds | Example category | Checks in the example |
|---|---|---|---|
| Technology-specific | Checks for your tech stack | GraphQL Security | Query depth attacks allowing unbounded recursion; field-level authorization bypass; introspection data leakage in production |
| Compliance-focused | Regulatory requirements | GDPR Compliance | Personal data processing without consent mechanisms; missing data retention limits; lack of data portability APIs |
| Business logic | Domain-specific vulnerabilities | Payment Processing | Transaction replay vulnerabilities; currency conversion manipulation; refund process bypass |

The technology-specific example is tied to a tool. Its three items concern how deep a GraphQL query can go, whether authorization can be bypassed on an individual field, and whether introspection leaks data in production.

The compliance-focused example is tied to a regulation, and each item describes something absent: consent mechanisms for processing personal data, limits on data retention, and APIs for data portability.

The business-logic example is tied to what the application does. Replaying a transaction, manipulating a currency conversion and bypassing the refund process are all abuses that belong to the payments domain.